**Q: What is "fallback credit" on the Claude API, and who is responsible for redeeming it?**

Fallback credit applies when a refused request is retried on another model: it keeps a cached conversation from being billed as a second cache write. Who redeems it depends on who does the retrying. With client-side fallback, the beta SDK middleware that retries refusals on models you list, the middleware redeems the credit on your behalf. If your app calls the Claude API over HTTP, or needs retry logic of its own design, you write the retry yourself and use fallback credit in it. With the middleware, each retry is still a separate request, billed at the fallback model's prices.